**List Skills on Google Cloud (Anthropic managed)**

List Skills, the Claude API's `GET /v1/skills` operation, is called on Google Cloud (Anthropic managed) through the host `claude.googleapis.com`. The project and the workspace ID are part of the URL path, which uses the location `global` and ends in `/invoke/v1/skills`. Authentication is a Bearer token printed by `gcloud auth application-default print-access-token`.

```bash
curl https://claude.googleapis.com/v1/projects/$ANTHROPIC_GOOGLE_CLOUD_PROJECT/locations/global/workspaces/$ANTHROPIC_GOOGLE_CLOUD_WORKSPACE_ID/invoke/v1/skills \
    -H 'anthropic-version: 2026-10-21' \
    -H "Authorization: Bearer $(gcloud auth application-default print-access-token)"
```